Staying compatible with existing implementations and with the OpenTelemetry semantic conventions is why three keys in the Model Context Protocol (MCP) `_meta` field skip the usual naming rule. Keys in `_meta` conventionally carry a DNS prefix, but the trace context keys `traceparent`, `tracestate` and `baggage` appear unprefixed. This exception to DNS prefixing was documented in MCP proposal SEP-414, created on 2025-04-25 and finalized since; any later changes show up in the current MCP specification and its changelog, not in the proposal.